When the work of a Claude-based support agent spans incredibly varied tasks, it can be divided among specialized conversations, each equipped with its own tools and system prompts. Something then has to direct the customer's opening query to the right one, and a decision tree handles that path. The arrangement adds a call to Claude, so latency can rise. The component that the decision tree sends queries through is a separate intent classifier.